A junior analyst named Tunde has a messy list of funds from three colleagues. One wrote down fund names, another copied the ISIN codes, and the third supplied CUSIP codes. He needs to see which category each fund might fall into under Europe's proposed rules, and he wonders whether he must first convert the list into a single format.

With the Clarity AI plugin for Claude, he can use what he has. The plugin searches investment funds by any of three identifiers: name, ISIN or CUSIP. For the funds searched, it returns simulated Article classifications under SFDR 2.0, the framework proposed by the European Commission.

Tunde can therefore look up the first colleague's funds by name, the second's by ISIN and the third's by CUSIP. He should record the results as simulated classifications, since SFDR 2.0 is a proposal.